MCP tunnel setup happens product by product. A tunnel gives Claude a path to a private Model Context Protocol (MCP) server, and you pick Claude Platform or Claude Enterprise according to where the server will be used. Using one server in both products means getting access for each and setting up a tunnel for each. On Claude Platform, access is a request to join the research preview; for Claude Enterprise, it comes from your Anthropic account team.